**Claude's vision capabilities for turning slides into text**

Claude's vision capabilities can convert a slide deck into a text representation of much higher quality than normal PDF text extraction allows. The Claude Cookbook makes this comparison in its recipe on charts, graphs and slide decks, where the deck is sent as a PDF through the Claude API to `claude-sonnet-5-5` and the model writes out the contents of the slides as text.